An aquarium's IT contractor is building a small status board, and one tile should turn green when the link between claude.ai and the tank-sensor tools has started properly. The link is a Claude Enterprise MCP tunnel on Kubernetes, and he needs a concrete value to compare against.

List the gateway pods by their label:

```bash
kubectl -n mcp-tunnel get pods -l app.kubernetes.io/component=gateway
```

In a healthy deployment, each pod shows `2/2` in the `READY` column. The tile should require that value from every listed pod. Any different output is a reason to find the case in the steps for checking an MCP tunnel.

Pod readiness is one of three connection signs. The `tunnel-client` log should also have `relay authenticated` lines that list the route names, and no `at capacity` line. He should label the tile modestly, since only a tool call through a connector proves that the domain and certificate are correct.